**Q: After converting a Zoom Video SDK frame from YUV420, I believe the Windows output buffer should be written blue first rather than red first. Do I have that right?**

You do. The conversion example in the Zoom plugin for Claude (Anthropic's knowledge-work-plugins repository) stores three bytes per pixel in BGR order, which it labels the Windows format, even though the buffer is named `rgbBuffer`. One step comes before the store: each computed channel is clamped to the range [0, 255]. In the code below, `yIndex` is the pixel's position, `y * width + x`.

```cpp
R = (R < 0) ? 0 : (R > 255) ? 255 : R;
G = (G < 0) ? 0 : (G > 255) ? 255 : G;
B = (B < 0) ? 0 : (B > 255) ? 255 : B;

rgbBuffer[yIndex * 3 + 0] = (unsigned char)B;
rgbBuffer[yIndex * 3 + 1] = (unsigned char)G;
rgbBuffer[yIndex * 3 + 2] = (unsigned char)R;
```